**Fewer prompts for sandboxed shell commands**

A developer who wants Claude Code to run routine shell commands without stopping for approval can use auto-allow together with Bash sandboxing, which has the operating system restrict the files those commands write and the hosts they contact. Under auto-allow, the majority of sandboxed Bash commands go through unprompted. Some prompts and blocks can remain: commands covered by an ask rule, PowerShell commands, and commands that begin by setting a variable are among those Claude Code may still stop on.